**Plugin tests that broke after an update**

Felix's test suite for his Claude Code mod (an add-on that extends Claude Code through hooks) passed for weeks. After an update, the tests comparing rendered output exactly began failing, and so did one that calls a slow method.

Claude Code 2.1.299 (October 14, 2026) made two changes to `claude plugin test` that explain this.

First, in `ui.render` trees, each mod's Box or Text root now carries a field naming the mod:

```js
part: { plugin }
```

Exact-tree assertions must include it, so Felix adds `part` to each expected root.

Second, a call to a mod's served `$` method fails if it has not answered within ten seconds, as it does in a session. Felix needs his slow method to answer inside those ten seconds for the test to pass.